**Question:** Our team keeps its sales rooms in Valuecase. If I've understood correctly, Valuecase MCP links Claude to our workspace so I can run those rooms from a chat. Is that right?

**Answer:** Yes. Valuecase MCP, the connection offered through the Valuecase App on the Claude marketplace, links Claude to your Valuecase workspace. According to the listing, it lets you create, manage, and monitor digital sales rooms and onboarding spaces directly from the conversation. Both kinds of space are covered, so the same connection serves sales rooms and customer onboarding. The listing also names tools that match those verbs, such as `create_space`, `archive_space`, and `get_space_summary`.